Years ago, Samuel's clinic-scheduling team wrote their input schemas against an older draft of the JSON validation standard. He wants to reuse them in a new server without rewriting each one.

The Model Context Protocol (MCP), specification 2026-07-28, allows this. A JSON Schema MAY carry a `$schema` field that names a dialect other than the default, 2020-12. Draft-07 is declared like this:

```json
{
  "$schema": "http://json-schema.org/draft-07/schema#",
  "type": "object",
  "properties": {
    "name": { "type": "string" },
    "age": { "type": "integer", "minimum": 0 }
  },
  "required": ["name"]
}
```

Without that line, the schema would be interpreted as 2020-12. Samuel should check his clients first: only 2020-12 support is mandatory, it remains the recommended dialect, and an implementation that doesn't support draft-07 MUST return an error saying so.